A robotics firm's inventory script calls the Claude Admin API over raw HTTP and reports exactly 20 access grants, though the team knows it has created many more.

The script is reading only the first page. The Workload Identity Federation (WIF) list endpoints for service accounts (non-human identities), federation issuers (registered identity providers) and federation rules (bindings between them) are paginated. They accept `limit`, the page size, from 1 to 100 with a default of 20, and a `page` cursor taken from the previous response. A rules list response looks like this:

```json
{
  "data": [{ "id": "fdrl_...", "name": "gha-deploy", "...": "..." }],
  "next_page": "..."
}
```

To continue, the script passes the `next_page` value as the `page` query parameter on its next request. Setting `limit` to 100 reduces the number of requests. Each request carries the API version header and an `org:admin` OAuth bearer token.